**Loading tracked-changes guidance only for users who ask for it**

Not every request to edit a DOCX file involves tracked changes, so an Agent Skill for DOCX processing does not have to keep that guidance in its main `SKILL.md` file. The file states the basic case in one line and leaves the rest to links:

```markdown
For simple edits, modify the XML directly.

**For tracked changes**: See [REDLINING.md](REDLINING.md)
**For OOXML details**: See [OOXML.md](OOXML.md)
```

`REDLINING.md` and `OOXML.md` get read by Claude only once the user needs those features. Showing basics and linking advanced content in this way is the conditional details pattern.